**I thought the Claude Enterprise Admin API only dealt with spend limits. Is group membership still a manual job?**

No, it covers more than spend. The Admin API has user-management endpoints, currently in beta for Claude Enterprise organizations, that let you create groups, add members, remove members and read your custom roles programmatically. For custom roles, the capability is read access.

Project tags are covered as well. These tags, also in beta, are labels such as a WBS code or client-matter number that eligible organizations use to see spend by tag. Through the Admin API you can list project tags, add values to a tag's list, and set the tags on a project.